**How does the assistant-ui sample map Managed Agents data onto threads and messages?**

It uses two mappings. First, the sessions are the thread list, a session being a running agent instance in Claude Managed Agents (beta). Second, a single reducer turns the session event log into the messages and tool cards shown in the conversation. Events are the messages exchanged between the application and the agent, such as user turns, tool results and status updates.

The app itself is a spreadsheet analyst in a chat built from assistant-ui primitives. Find it under `managed-agents/assistant-ui` in the `anthropics/claude-quickstarts` GitHub repository.